Custom furniture orders reach a woodworking shop through an agent on the Claude API. For each order the developer makes one model call to turn inches into millimeters, another to find the price for a timber code, a third to total the board area, and a fourth to reshape the result as CSV for the cutting software.

None of those four steps needs a model. A format conversion, a lookup by key and arithmetic that the application can do all belong in ordinary code. In a multi-turn agent the number of calls is often the dominant part of the wait, because each call pays its own time to first token, so every step taken off the model removes one of those waits.

Claude keeps the work that calls for judgment, such as interpreting a customer's loosely worded description of a bookshelf.